Five calls, spread across more than one speaker, is the minimum for a pattern found in transcripts to count as High confidence in Tribe AI's Brand Voice plugin for Claude Cowork. A pattern heard in three or four calls earns Medium, as does one traced to a single top performer. Anything seen in just one or two calls stays at Low. These call counts come from the plugin's confidence scoring guide and apply to the Language Patterns section of generated brand guidelines.